**Q: When my developers hit a usage limit in Claude Code, can the interrupted task pick itself back up? And can I, as admin, control that?**

Yes on both counts, with Claude Code v2.1.234 or later. After a session or weekly limit on a subscription plan, Claude Code can wait for the reset and then continue the interrupted task automatically. In some situations it begins that wait without being asked, and in others the developer selects it from `/rate-limit-options`.

To decide for your whole fleet whether Claude Code starts the wait on its own, set `autoContinueAtUsageLimit` in managed settings, the organization-level configuration that administrators deploy.